**The `web_search` configuration of a Bedrock agent in Terraform**

The Anthropic Terraform provider, which is in public beta, represents a Managed Agents agent on Amazon Bedrock with the resource `anthropic_beta_bedrock_agent`. Settings for the agent's web search tool live in the block `tools.agent_toolset_20260401.configs.web_search`. The block has five attributes, and all of them are optional: `allowed_domains`, `blocked_domains`, `enabled`, `permission_policy` and `user_location`.

Two of the five filter results by host. With `allowed_domains`, a list of strings, the search returns only results whose host is a listed domain or a subdomain of one. With `blocked_domains`, also a list of strings, the search never returns a result whose host is a listed domain or a subdomain of one. The two filters are mutually exclusive, so a configuration cannot set both.

Both lists follow the same format rules. An entry is a plain hostname, such as "docs.example.com" or "ads.example.com", written without a scheme or a port. An optional path suffix after the hostname is accepted. A list may hold at most 64 entries. An empty list is rejected, and the way to apply no filter of that kind is to omit the field.

Localization is handled by `user_location`, which gives an approximate location for the user. It has four optional string fields:

- `city` holds a city name.
- `country` holds a two-letter ISO 3166-1 country code in uppercase.
- `region` holds a region or state name.
- `timezone` holds an IANA timezone identifier, for example "America/Los_Angeles".

The remaining attributes, `enabled` and `permission_policy`, govern whether Claude has the tool at all and whether its calls need confirmation.